# The `login_notice` setting on the Claude apps gateway

`login_notice` is an optional Claude apps gateway setting, added in Claude Code 2.1.319 on November 6, 2026. It displays a message that the gateway's operator defines. The message shows up in two places: on the gateway's browser verification page, and on the sign-in screen of Claude Code.